**Telling which MCP server a tool call came from**

While a Claude Agent SDK agent explores a repository through the Git MCP (Model Context Protocol) server, its activity shows calls like `mcp__git__git_log`, `mcp__git__git_status` and `mcp__git__git_branch`. Each name has three parts joined by double underscores: the prefix `mcp`, the server name, and the tool name, which gives the pattern `mcp__<server>__<tool>`. To allow the Git server's tools without listing each one, the Python example in the Claude Cookbook puts a single entry in `ClaudeAgentOptions`:

```python
allowed_tools=["mcp__git"]
```